Approving new access requests, removing terminated users on time, restricting and monitoring admin or superuser access, recertifying user access on a defined schedule, setting password rules for complexity, rotation and lockout, and preventing conflicting access are six controls over who can use a company's systems. In order, they are provisioning, de-provisioning, privileged access management, periodic access reviews, password policies and segregation of duties enforcement. Together they form the access controls group of IT general controls (ITGCs) in audit-support, Anthropic's SOX 404 skill in the finance plugin.